Marta maintains a logistics planner that calls Claude Sonnet 5.5 through the Anthropic Python SDK. Some jobs are quick lookups and others are knotty routing problems, and she wants a dial for how hard the model works on each. She goes looking for a number of tokens to assign to reasoning.

Claude Sonnet 5.5 uses an effort level rather than a token budget. Its extended thinking is adaptive, meaning the model chooses how much to think per request, and Marta steers that choice through `output_config`. The accepted values for `effort` are `"low"`, `"medium"`, `"high"`, `"xhigh"` and `"max"`, and the default is `"high"`.

```python
response = client.messages.create(
    model="claude-sonnet-5-5",
    max_tokens=16000,
    thinking={"type": "adaptive"},
    output_config={"effort": "xhigh"},
    messages=[{"role": "user", "content": routing_problem}],
)
```

For the quick lookups she can pass `"low"` instead. At lower effort, Claude Sonnet 5.5 is more likely to skip thinking entirely.